Sunita maintains a Claude Code mod that stops finished subagents from being started up again. It works on her machine, but on a build server pinned to a Claude Code version older than v2.1.299, subagents resume anyway and her hook shows no activity.

Her mod refuses resumed runs by returning `{ deny: reason }` from an `agent.spawn` hook. The event for a resumed run requires Claude Code v2.1.299 or later. Before v2.1.299, an `agent.spawn` hook didn't run at all when a subagent resumed, so on the server there is nothing for her hook to deny.

For those older versions, Sunita targets the tool call instead. She adds a hook on the `tool.call` event that matches the `SendMessage` tool, and uses it to refuse the `SendMessage` calls that resume a subagent.